Creating and renaming a group in Claude Enterprise (claude.ai) use the same HTTP method, `POST`, and the URL tells them apart. Without a group ID, the request makes a new group; with an ID appended, it renames an existing one. Sending `DELETE` to the ID path removes the group. The Admin API paths are `/v1/organizations/rbac_groups` and `/v1/organizations/rbac_groups/{rbac_group_id}`, and Claude Console (Claude Platform) organizations cannot use either.